**Logging a meeting when one attendee is missing from HubSpot**

A meeting ends, the user wants it recorded in HubSpot, and one person on the calendar invite has no contact record there. Anthropic illustrates this case with invented data: a 30-minute Google Meet titled "Acme — technical deep dive", attended by the user, an existing contact and a newcomer. None of the names, the company or the deal are real. The scenario demonstrates the call path of crm-autopilot, a skill in the small-business plugin, and is written up in the file `log-call-happy-path.md` in the anthropics/knowledge-work-plugins repository on GitHub.